"Super-structured, high-performance prompts" for Claude come from pairing two kinds of technique. Examples supplied to Claude, known as multishot prompting, go inside `<examples>` tags. Step-by-step reasoning, known as chain of thought, is marked with `<thinking>` tags and the result with `<answer>` tags, for instance through this instruction:

```
Before answering, explain your reasoning step-by-step in <thinking> tags
```

A reference answer in the evaluation set of Anthropic's Claude Cookbook retrieval augmented generation (RAG) guide, published in July 2024, credits the result to combining XML tags with these other prompt engineering methods.